# Decision guide: which Compliance API delete endpoint to call

For claude.ai chats, files and projects in Claude Enterprise organizations, the Compliance API offers four delete endpoints. Choose by what you are removing.

| Target | Endpoint | Reach |
| --- | --- | --- |
| A chat | Delete chat | The chat, its messages, and files attached to those messages |
| A file | Delete file | Works for chat files and for project files |
| A project document | Delete project document | One document, named by ID |
| A project | Delete project | An entire project |

**When the target is a project attachment,** look at its `type` field in the List project attachments response, since attachments have two shapes. A `project_file` is a file upload, which fits Delete file. A `project_doc` is a plain-text document, which fits Delete project document.

Don't decide from what the user originally uploaded. When claude.ai converts a document such as a Word file to text as it is added to a project, the attachment is a `project_doc`, with a `claude_proj_doc_` ID and the MIME type `text/plain`.

**When you want to inspect the item first,** the same `type` field selects the read endpoint: Download file content for `project_file`, and Get project document content for `project_doc`.

**Whichever endpoint you pick,** two conditions hold:

- The Compliance Access Key must carry `delete:compliance_user_data`. Having `read:compliance_user_data` doesn't include it, because the two scopes are granted separately at key creation.
- A successful delete is final, and no recovery window follows it. A chat removed with Delete chat can't be brought back and drops out of list responses. Final does not mean exhaustive, though: some related content can survive. Code artifacts that Claude created in a chat, for instance, outlast the chat's deletion.